**GetFile and DownloadFile in the Claude Files API**

GetFile returns a file's metadata in the Claude Files API, and its SDK method is named `retrieve_metadata`. DownloadFile is a separate operation that returns the file's content, at a path ending in `/content`.

```
GET /v1/files/{file_id}            GetFile
GET /v1/files/{file_id}/content    DownloadFile
```

Both identify the file by `file_id`. The Files API is out of beta and works without a beta header.